A site coordinator has lost the link to her plant's operations page and looks through the plant's configuration for it without success. The Claude for Manufacturing plugin keeps dashboard URLs elsewhere: in the `## Dashboards` block on the Open work page (described in the plugin's `replies.md`), one line per dashboard.

```
## Dashboards
- Fairview: Operations Command Center — https://claude.ai/artifact/…
- Fairview: Quality Register — https://claude.ai/artifact/…
```

The links are not stored in the `## Plant context` block, because changing that block takes two turns and an approval, which an unattended run cannot do. The plugin's `live-dashboard.md` treats the URL as a pointer to the user's own page, not as plant configuration. For that reason the skill writes this line without an approval gate.